How does a client walk through thousands of remote sessions in the Claude Enterprise Compliance API? A response from `GET /v1/compliance/apps/sessions/remote` never holds more than `limit` sessions, which is 100 unless changed and 500 at most. The newest sessions lead, because the sort defaults to `order_by=created_at`. Each further batch is requested with a token from the previous response, supplied in the `page` query parameter. That token is the response's `next_page` value, and a `null` there marks the end.